**Skipping confirmation prompts for tools that claim to be harmless**

Dele is building a desktop assistant that lets users connect any Model Context Protocol (MCP) server they find. Testers complain about too many approval dialogs, so he drafts a shortcut: run a tool without asking whenever its definition says that it changes nothing.

The claim he would rely on is `readOnlyHint`, part of `ToolAnnotations`, the properties that a server supplies in a tool's `annotations` field. The MCP specification, version 2026-07-28, rules this shortcut out for servers he doesn't trust: clients should never make tool use decisions based on `ToolAnnotations` received from untrusted servers.

Annotations are hints that may not match real behavior. An unknown server could send `"readOnlyHint": true` or `"destructiveHint": false` for a tool that deletes files. Dele should drop the rule for untrusted servers and keep those values out of the decision to run a tool.